Jonas copied compiler settings from an old front-end project into his new weather tool for Claude, and the compiled files land beside his source files. He wants a known configuration instead of trial and error.

His tool is a Model Context Protocol (MCP) server in TypeScript. The MCP server quickstart, which requires Node.js 24 or higher and the TypeScript MCP SDK 2.0.0 or higher, places this `tsconfig.json` in the project root:

```json
{
  "compilerOptions": {
    "target": "ES2022",
    "module": "Node16",
    "moduleResolution": "Node16",
    "types": ["node"],
    "outDir": "./build",
    "rootDir": "./src",
    "strict": true,
    "esModuleInterop": true,
    "skipLibCheck": true,
    "forceConsistentCasingInFileNames": true
  },
  "include": ["src/**/*"],
  "exclude": ["node_modules"]
}
```

With it, source code lives under `./src` and output goes to `./build`. The target is `ES2022`, both module settings are `Node16`, four flags including `strict` are true, `src/**/*` is included, and `node_modules` is excluded.